The testdino-sessions skill, from the TestDino plugin in anthropics/claude-plugins-community, sets out a preferred flow for Claude to follow with TestDino's exploratory testing sessions:

1. Call `health` if `projectId` is not known.
2. Discover sessions with `list_sessions`.
3. Inspect one session in detail with `get_session`.
4. Make session changes with `create_session` or `update_session`.

The first step is conditional, so it applies only when the project's ID is still missing.